**When a streamed thread turn counts as recorded**

The Claude SDK's message thread helper (beta header `message-threads-2026-08-12`) records a streamed response once the stream reaches `message_stop`, so consume every event up to the end. Code that quits sooner has one more duty: end the stream so that the thread can take another turn. Java, Ruby and PHP do that with `close()`, and Go with `Close`. TypeScript code calls `abort()` or exits the loop. Python code exits the `with` block. C# code disposes of the enumerator, which happens when it leaves `await foreach`.